**Is a restart needed after rotating the egress proxy token?**

No restart is needed: a Claude Code self-hosted runner (public beta, Team and Enterprise plans) puts a rotated `Proxy-Authorization` token on new connections by itself. An existing connection is the exception, since it keeps working under the old token until the proxy closes it or the runner exits. The reason is that the value is fetched afresh for every connection the runner's `127.0.0.1` listener makes to the proxy, by rerunning `--proxy-authorization-command` or rereading `--proxy-authorization-file`. Those flags need Claude Code v2.1.238 or later.